To halt an agent's graded work and get the session back for a question or a rewritten goal, a Claude Managed Agents (beta) client needs the session `idle` and the running outcome paused. One event does both, marking the outcome `result: "interrupted"` and leaving the session ready for a conversational turn or another `user.define_outcome`. This does not work while the session is paused at its session budget, where the outcome stays active. The event to send is `user.interrupt`.